**Q: Registering the self-hosted Claude Managed Agents deployment as a client on our OAuth server. What will its client assertion look like, and should I leave other grant types enabled just in case?**

Turn them off. A client is needed only if your authorization server requires one, and it should be allowed only the JWT bearer grant type that workload authorization grants (the deployment's signed JWTs) use.

Register it with `private_key_jwt` under the deployment's key set, and pick an ID other than the deployment's issuer URL. The client assertion has your authorization server's issuer URL as `aud`, and its `exp` is 150 seconds after its `iat`. Accept each `jti` once.